An online language school has several services pinned to different older Sonnet and Haiku versions, and a developer is building a spreadsheet of what each costs and how much text it holds. These are the Claude Platform base prices per million tokens (MTok):

| Model | Input | Output | Context window | Max output |
| :-- | :-- | :-- | :-- | :-- |
| Claude Sonnet 5.5 | $2 | $10 | 1M tokens | 128K tokens |
| Claude Sonnet 5 | $2 | $10 | 1M tokens | 128K tokens |
| Claude Sonnet 4.6 | $3 | $15 | 1M tokens | 128K tokens |
| Claude Haiku 4.5 | $1 | $5 | 200K tokens | 64K tokens |

The lesson generator on Claude Sonnet 4.6 pays more than the two Sonnet 5 versions for identical limits. Claude Haiku 4.5 is the cheapest of these four, but it is also the only one limited to 200K of context.